A team lead has a pull request that renames an attribute and converts the stored values correctly. The same pull request also tightens which values another argument accepts, and the author argues that the conversion excuses the whole thing.

It does not, under REVIEW.md in the anthropics/terraform-provider-anthropic repository. The exception for a break that comes with a state migration covers the migrated type or attribute and the configuration edit that goes with it, and nothing else in the pull request.

Three kinds of change stay blocking because no migration helps with them: narrowed validation, a forced replacement, and a different request at apply. The team lead therefore reviews the rename as an allowed case, checking its conditions, and reports the tightened rule separately as a breaking change, since it is narrowed validation.